Browser actions let Claude Cowork handle tasks that touch websites: Claude can open sites, read pages, click, type and fill forms. On desktop, Claude uses a browser built into the Claude Desktop app by default, with nothing to install. If the user already uses Claude in Chrome, Claude works in the user's own browser instead. The preferred browser can be changed anytime in Settings > Cowork. Browser use needs the Claude Desktop app for macOS or Windows, open and connected.